# Decision guide: stalls, retries and routing in Claude Code

Claude Code versions 2.1.196 to 2.1.199 changed how the tool reacts to connection trouble and to custom endpoints. Match the situation to the behavior below.

**A response stream goes silent.** The streaming idle watchdog handles this case. Version 2.1.196 switched it on by default for all providers. When a response stream produces no events for 5 minutes, the watchdog aborts and retries. To turn it off:

```bash
export CLAUDE_ENABLE_STREAM_WATCHDOG=0
```

**The server returns a 429.** Check whether it relates to your usage limit. For subscribers, 2.1.199 began retrying transient server rate-limit errors, meaning 429s unrelated to the usage limit, automatically and with backoff. Such errors previously failed the turn.

**More retries are needed.** `CLAUDE_CODE_MAX_RETRIES` has a cap of 15. As of 2.1.199, `CLAUDE_CODE_RETRY_WATCHDOG` lifts that cap, and it raises the default retry count for non-capacity transient errors to 300.

**A gateway upstream reports that a model is not found.** Since 2.1.198, a model-not-found response advances the gateway's failover chain. That version also added Claude Platform on AWS (`anthropicAws`) to the upstream providers.

**Remote Control is unavailable.** Look at `ANTHROPIC_BASE_URL`. From 2.1.196, Remote Control is disabled when that variable points at a non-Anthropic host. The rule matches what already happened under `CLAUDE_CODE_USE_BEDROCK`, `CLAUDE_CODE_USE_VERTEX` and `CLAUDE_CODE_USE_FOUNDRY`.